Two settings, `model_id_overrides` and `model_map`, name a newer model on a self-hosted Claude Managed Agents server, and `inference.provider` decides which one you edit. `model_id_overrides` serves `vertex`, meaning Claude Models on Google Cloud (Google managed), and `foundry`, meaning Microsoft Foundry. `model_map` serves `gateway`, a model gateway that you run. "Newer" here means newer than the server's release. A change to either setting calls for restarting your servers.